**I swear my prefix never changes, but Claude reports no cache reads. Will staring at the token counts tell me which part is off?**

They won't. Zero `cache_read_input_tokens` across repeated Claude API requests with supposedly identical prefixes points to a silent invalidator: something that alters the prompt's bytes without causing an error, such as a timestamp or a reordered JSON key.

The `usage` fields show that the prefix broke, because reads collapse, often to zero. They can't show where, since a read can only land on a position where an earlier request wrote a breakpoint. To locate it, capture the rendered prompts of two requests and diff their bytes. Cache diagnostics, an opt-in server-side comparison on platforms that offer it, can also localize the point of divergence.